`Client::from_env()` is the Claude API Rust SDK's counterpart to a zero-argument client: it is called with no key argument. `Client::new(key)` is the alternative, and it takes an explicit API key. Whichever constructor you choose in this beta SDK, build a single client and clone it for reuse.

```rust
use anthropic::Client;

let client = Client::from_env()?;
let another = client.clone();
```